A local news site stores agent instructions for headlines, corrections and election tables in GitHub, some with helper scripts. Its developer has been maintaining a hand-written index in the system prompt that says which file covers which job and where it lives.

Repository skills in Claude Managed Agents already supply that index. When a session on a cloud sandbox mounts the repository through a `github_repository` resource, the root `.claude/skills` directory is scanned at session start. For every skill found, the agent sees its name, its description and its path in the sandbox. Once a task matches a skill, the agent reads that skill's `SKILL.md`, along with any scripts or resources shipped with it.

A request to format vote counts would therefore lead the agent to `.claude/skills/election-tables/SKILL.md` and its scripts. The developer's job is to place each skill in its own directory, one level under `.claude/skills`.